**`--reference-image` with Nano Banana 2**

`--reference-image` is a repeatable flag in the QuickDesign CLI that passes up to about 5 references to Nano Banana 2 (Gemini 2.5 Flash Image). The references are labeled in submission order as `@Image1`, `@Image2` and so on. The QuickDesign skill in anthropics/claude-plugins-community notes that Seedance R2V (reference-to-video) shares the `@Image1` syntax. Nano Banana also accepts "the first image / second image" wording, but the skill says to stick with `@Image1` for consistency across the pipeline.

```bash
quickdesign image generate --model nano-banana-2 \
  --reference-image avatar.jpg \
  --reference-image product-side.jpg \
  --reference-image product-top.jpg \
  --aspect-ratio 9:16 --resolution 2K \
  -p "..." -o ./edit.png --wait
```